# Which package supplies the MCP App server helpers

One extra import is enough to give a JavaScript MCP server the helpers for an MCP App, the interactive UI it can show in a Claude conversation. The server class `McpServer`, the transport `StreamableHTTPServerTransport` and the Express factory `createMcpExpressApp` still come from `@modelcontextprotocol/sdk` (1.x). The wrappers that fill in UI metadata on tools and resources, plus the constant for the required MIME type, live in a second package. They are `registerAppTool`, `registerAppResource` and `RESOURCE_MIME_TYPE`, exported by `@modelcontextprotocol/ext-apps/server` (1.x).

```js
import { registerAppTool, registerAppResource, RESOURCE_MIME_TYPE } from '@modelcontextprotocol/ext-apps/server';
```